**Worked example: taking a sign-up app from Claude to Netlify Enterprise**

Suppose a team wants a small app through which colleagues register for workshops. This hypothetical walk-through maps each stage to what the Netlify Enterprise listing on the Claude Marketplace says the platform offers.

*Stage 1: shipping the first version.* The team builds the app in Claude Code. According to the listing, apps, sites and agents can be shipped straight from Claude Code to a global edge network, and the same holds for work that starts in Claude artifacts.

*Stage 2: reviewing edits.* Someone reworks the registration page. The listing promises preview URLs on every change, so this edit has a web address at which the team can look at it.

*Stage 3: adding a backend.* The app has to collect entries, recognize who is signed in and keep the registrations. Forms, identity and data storage are among the capabilities that the listing says come built in, along with serverless functions and edge functions for running server-side code. The listing describes this as adding backend capabilities without infrastructure, so that Claude-generated apps work end to end on day one.

*Stage 4: growing.* The app is later opened to many more people. For teams moving from prototype to production at scale, the listing offers enterprise support and SLAs (service-level agreements), which it spells out as dedicated support, uptime guarantees and expert onboarding.